A sales director and a portfolio manager both ask for a profile of the same company. They wonder whether each will receive the identical stock paragraph from the data provider.

They should not, under Content Quality Rule 11 of the tear-sheet skill in the S&P Global plugin (anthropics/financial-services on GitHub). The rule calls the company summary from S&P Capital IQ (CIQ) "an input, not an output" and forbids pasting it verbatim into any tear sheet. Each audience type needs a different description, so the skill tells Claude to rewrite every narrative section for its reader:

- Equity research: concise and thesis-oriented
- IB (investment banking): pitchbook prose
- Corp Dev (corporate development): product-focused
- Sales/BD (business development): plain language

The sales director's version is meant to be plain, and the portfolio manager's equity research version short and built around a thesis.